`profile` is the scope to add in Sign in with Claude (Claude Platform, beta) when an app needs the user's name. Without it, `openid email` supplies the user's identity and email address, which the approval page presents as **Confirm your identity** and **Share your email address**. With these scopes, the approval page does not ask the user for an organization.